A math-tutoring service has a home-made classifier that guesses how hard each student question is and picks a fixed reasoning allowance for it. The developer wrote it for an earlier Claude model and is now working with Claude Opus 4.8.

That older design matches extended thinking, the manual mode on earlier models in which the developer sets `budget_tokens`. Claude Opus 4.8 uses adaptive thinking instead: the model itself decides how much to think.

The developer's control is the effort parameter, which steers adaptive thinking. On the Claude API, Claude Opus 4.8 defaults to `high` effort, so requests that leave the parameter unset get `high`. The tutoring service can hand the per-question judgment to Claude Opus 4.8 and steer it through effort. Defaults vary across models: Claude Opus 5.6, for example, defaults to `medium`.